**How do I look up a single External Storage in my organization through the Claude API?**

*I have the ID of a storage bucket that our organization has registered with Anthropic. Which call gives me just that one record?*

Use the Get External Storage endpoint, part of the Claude API's beta organization API. Send a GET request with the ID in the path:

```
GET /v1/organizations/external_storage/{external_storage_id}
```

The call retrieves one External Storage in the organization and returns it as a `BetaExternalStorage` object. An External Storage is a bucket in your organization's own cloud account that Anthropic writes inference data to, from each Workspace the storage is attached to. The documented example requests include the beta header `anthropic-beta: efs-2026-10-01`.